Marcus loads recipe text into two search indexes for a meal-planning app. Twice he has updated the embedding index and forgotten the keyword index, so the two drifted apart and some recipes turned up in only one.

The Python `Retriever` class for hybrid search in Claude Academy's "Claude with Amazon Bedrock" course addresses this by owning the loading step:

```python
class Retriever:
    def __init__(self, *indexes):
        self._indexes = list(indexes)

    def add_document(self, document):
        for index in self._indexes:
            index.add_document(document)
```

The constructor accepts any number of indexes through `*indexes` and stores them in a list. In the course, these are a `VectorIndex` for semantic search and a `BM25Index` for lexical search. The `add_document` method loops over that list and hands the document to each index. Marcus calls `add_document` once on the `Retriever`, and every index receives the recipe.